**Finding a TRES report that isn't in the skill's table**

Because an organization's report catalog in TRES Finance changes over time, a fixed table of reports can fall behind. The tres-report-create skill for Claude Code therefore tells Claude not to guess when a report is missing from its table, but to work it out from the schema. The authoritative list, with each report's name, export type, entities type and description, comes from the `availableReportTypes` query:

```graphql
query { availableReportTypes { name exportType entitiesType llmDescription } }
```